# Feasibility answer: can IAM actions give metadata-only access on Claude Platform on AWS?

**Request.** An inventory dashboard should inspect individual files, skills, batches and sessions without being able to fetch what they contain.

**Finding.** The `Get` actions do not make that split. Claude Platform on AWS names its AWS IAM actions in `VerbNoun` form so that `Get*` and `List*` mark off reads from writes. The line they draw is read versus write, and content sits on the read side.

- **Files.** `GetFile` covers `GET /v1/files/{id}` and also `GET /v1/files/{id}/content`, which returns the bytes. The other file actions are `ListFiles` (`GET /v1/files`), `CreateFile` (`POST /v1/files`) and `DeleteFile` (`DELETE /v1/files/{id}`).
- **Skills.** `GetSkill` covers the skill at `GET /v1/skills/{id}`, its version list at `/versions`, a single version at `/versions/{version}`, and the download at `/versions/{version}/content`.
- **Batches.** `GetBatchInference` covers `GET /v1/messages/batches/{id}` together with `GET /v1/messages/batches/{id}/results`.
- **Sessions.** `GetSession` covers metadata, events, the event stream, resources and threads, down to each thread's events and stream. The events are the conversation history.

**Managed policies.** `AnthropicReadOnlyAccess`, `AnthropicInferenceAccess` and `AnthropicLimitedAccess` each contain a `Get*` wildcard that takes in `GetBatchInference` and `GetSession`. `AnthropicSelfHostedEnvironmentAccess` names `GetSession` explicitly, so it too opens conversation history.

**Option.** The collection routes have actions of their own. `ListFiles`, `ListSkills` (`GET /v1/skills`), `ListBatchInferences` (`GET /v1/messages/batches`) and `ListSessions` (`GET /v1/sessions`) can be granted by name while the matching `Get` actions are withheld. The dashboard then loses the per-item routes along with the downloads.